**Q: What's `drop_block` actually for? A fix, or a debugging aid?**

Mainly a debugging aid. On Claude Fable 5.2, a `thinking` block is valid only against the `system` prompt, `tools` and messages before it. If your code builds the `messages` array and alters any of those, the default `prefix_mismatch_behavior`, `"error"`, produces a 400.

To locate such edits, run a session on `claude-fable-5-2` with the `thinking-binding-controls-2026-08-01` beta header and `prefix_mismatch_behavior: "drop_block"`. The affected blocks are dropped and the session continues. Log `input_transformations`, then fix the cause of every `prefix_binding_mismatch` entry.

In production, `"drop_block"` is only a stopgap while you repair the edits, because dropping blocks can raise output tokens.